In the tres-wallets-upload skill of the TRES Finance plugin for Claude Code, Step OC-1 begins the on-chain flow by asking how the user will provide their wallets. Claude poses the question with `ask_user_input_v0`:

```
question: "How would you like to add your wallets?"
options:
  - "Upload a file (CSV or Excel)"
  - "Enter manually in a table"
type: single_select
```

After waiting for the response, Claude proceeds to the matching option in Step OC-2, where the wallet data is collected.